The `org:admin` scope has a limit described in the Anthropic Terraform provider's documentation for the `anthropic_service_account` data source: "A token with `org:admin` scope can do only what the service account's roles allow." A service account is a named non-human identity within the caller's organization, and its roles bound what such a token can do. The same documentation states that rules granting `org:admin` are managed in the Console. Both statements appear in the description of the `organization_role` attribute.